# Four signals about an EFS bucket and what each one proves

Enterprise Frontier Safeguards (EFS, in beta) offers customer-owned storage, which keeps a workspace's Sealed Safety Data in a bucket in your own cloud account. Operators of a Cloud Storage bucket see several indicators, and they differ in how much they establish.

| Signal | What it tells you | Its limit |
| --- | --- | --- |
| **Active** status | At least one workspace is set to use the bucket. | It can appear before any objects arrive. |
| `status.healthy` in the Admin API | For an `available` or `active` bucket, whether the latest check passed. | It can stay `true` after the bucket stops working. |
| Email | Nothing you should depend on. | Don't rely on one to warn you of a failure. |
| New objects under `slab/` | Sealed Safety Data is arriving. | On a shared bucket, they don't confirm a new workspace's change. |

**Active** describes configuration and is not evidence that data is being stored. When `healthy` is `false`, the Claude Console shows **Failed last check**, but the absence of that label doesn't mean that writes are succeeding.

New objects under `slab/` are therefore the thing to watch, both at setup and afterward. When you notice a failure, restore the bucket and tell your Anthropic account team as soon as you can, because data can otherwise be lost.

The last row's limit applies when you attach a workspace to a bucket that another workspace already sends data to. Fresh objects there don't show that the new workspace's storage change took effect. In that situation, ask your Anthropic account team before you send real traffic to the new workspace.